The Adobe Experience Manager (AEM) plugin in the Claude marketplace works with assets as well as pages. Its listing says it can search for assets in AEM and generate renditions of them, meaning derived versions of an asset. The examples named are resizing or converting an image, finding and applying Smart Crop, and creating a channel-specific rendition for social and marketing channels.